Screenshots returned to the Claude API's computer toolset (`computer_toolset_20260801`) play two roles in computer use. They show Claude the desktop, and they define the coordinate system: every position that Claude requests is expressed in the pixels of the full screenshots your application returns. A `zoom` call does not switch coordinates to the zoomed image. Each screenshot must already fit the model's image limits at the moment your application sends it back.